**Q: Someone told me Binti's AI tools roughly halve the time it takes to write up a home visit. Is that accurate?**

Yes, going by what social workers reported. According to Anthropic's case study on Binti, a child welfare technology company, social workers using Binti's Claude-powered AI tools reported a 50% reduction in home visit report writing time, from 3-4 hours to under 2 hours. Some of them saw time savings as high as 75%. The case study connects the drop to Binti Form and Case Note Completion, a feature that turns recordings of family meetings or handwritten notes into AI-drafted documentation for the worker to review.